**Can I reuse a pod where an agent already ran commands?**

*For the ping check on self-hosted Claude Managed Agents (Kubernetes), I've got a sandbox left from a `hostname` test. Good enough? Also, how do I see pod IPs?*

Pick different pods. The check, which tests whether pings bypass network policies, needs two running sandbox pods in which no session has run a command. This lists sandbox pods along with their addresses:

```bash
kubectl -n cma get pods -l anthropic.com/role=sandbox -o wide
```

If fewer than two qualify, make them: start two sessions of an agent that has no tools, and send a message to each one. Then list the pods again and ping one from the other.